Claude Opus 5.6 fast mode has an Anthropic price of $8 per million input tokens and $40 per million output tokens, and that price applies on Claude Models on Google Cloud (Anthropic managed). Fast mode is the premium option for up to 2.5x higher output tokens per second. The separate, partner-operated offering Claude Models on Google Cloud (Google managed) works differently: Google Cloud sets fast mode prices there, including the one for Claude Opus 5.6.